The Claude customer support agent guide has two prerequisites: a Claude API key, stored in the `ANTHROPIC_API_KEY` environment variable, and Python 3.10 or later. Three Python packages are also required, and one command installs them all:

```bash
pip install anthropic streamlit python-dotenv
```

With the key, the interpreter, and the `anthropic`, `streamlit`, and `python-dotenv` packages in place, a developer is ready to follow the guide and build the support chatbot.